"None" is what a staffing coordinator's terminal tool prints for a director's Claude Enterprise cap, after looping slowly through people one request at a time. The Spend Limits API, available to Claude Enterprise organizations only, reads several members' effective limits (the caps that apply to them) in one call. With the Python SDK and an Enterprise Admin API key holding `read:spend_limits`:

```python
client = anthropic.Anthropic()

effective_limits = client.beta.organization.spend_limits.effective.list(
    user_ids=["user_01AbCdEfGh", "user_01JkLmNoPq"], limit=100
)

for effective_limit in effective_limits:
    scope = effective_limit.scope
    if scope.type == "user":
        amount = effective_limit.amount or "unlimited"
        print(f"{scope.user_id}: {effective_limit.period_to_date_spend} of {amount}")
```

The `scope.type == "user"` check comes before `scope.user_id` is read. A null `amount` means the member has no cap, so `or "unlimited"` puts a readable word in its place.